**Q: My team keeps everything in MeisterTask. Is there any way to get Claude to work with it?**

Yes. MeisterTask has a listing in the Claude marketplace on claude.com, with an "Add to Claude" button. The integration is summarized there in one line: "Create, search, and update tasks, projects, and notes." So the three kinds of objects Claude can work on are MeisterTask tasks, projects, and notes, and the three kinds of actions named are making new ones, finding existing ones, and changing them. The connection runs through the MeisterTask MCP server, which links a MeisterTask workspace to an AI assistant once the assistant has been authorized.